**Q: We use two covered models, and one has a later traffic-separation deadline from Anthropic. We'd like ZDR on that one early. What's the order?**

A: Using the later-date model with zero data retention (ZDR) before its date requires accepting the Platform Zero Data Retention terms. Since your other model is also covered by those terms, separate its traffic first: approved end customers in the ZDR workspace, all others in the workspace with 30-day retention. Then accept. The later-date model's own traffic must be separated by the date Anthropic gave you. On Claude Platform, that later date applies only to the specific model it was given for.